**Q: How do I remove identifying details from a file before giving it to AI?**

Start by making a copy of the document, and do the editing there. Claude Academy's AI Fluency for Small Businesses course recommends three changes:

1. Replace names with placeholders such as "Customer A" or "Vendor X."
2. Remove exact figures if they aren't needed.
3. Delete contact information entirely.

The three kinds of detail get different treatment. Names are swapped for stand-ins, and figures come out only when the task doesn't need them. Contact information gets no placeholder and is simply deleted. The principle behind all three steps is to strip what isn't needed before sharing data with AI.